While tidying up a setup for a news-summarizing service, an engineer tries to remove the registration of a Google Cloud Storage bucket that no workspace ever used. The request is refused anyway, and the error mentions a policy.

The registration is an External Storage, Anthropic's record of a bucket for customer-owned storage in Enterprise Frontier Safeguards (in beta). When the Admin API's delete fails, check `error.details.error_code`. The value `external_storage_in_workspace_policy` means that your organization's policy lists the bucket. Remove the bucket from the policy in the Claude Console, then send the delete again. In the Python SDK:

```python
client = anthropic.Anthropic()

deleted = client.beta.organization.external_storage.delete(
    "estrg_01SDCCSbTxrXDpWc1phhtcfK"
)

print(f"id: {deleted.id}")
```

A successful delete leaves the bucket and Anthropic's grants in your Google Cloud project.